**Q: My review bot on Claude Opus 5 reports surprisingly few findings. The prompt says "be conservative" and "only report high-severity issues." Is the model missing bugs?**

Look at the prompt first. Claude Opus 5 might follow instructions like "only report high-severity issues" or "be conservative" literally, and then it reports less. A short list of findings can therefore come from your wording, since the model itself finds real bugs at a high rate per pass.

The recommended pattern splits the job in two. Ask Claude Opus 5 to report everything it finds, and do the filtering in a separate pass. Severity thresholds then apply to the full set of findings instead of limiting what gets reported in the first place.